**Keeping a clock or countdown current in a mod's pane**

A clock, a countdown, or a value that comes from outside the session goes stale in a Claude Code mod's pane, because Claude Code doesn't rerun the `ui.render` hook on a timer. The mod supplies the schedule itself by requesting a redraw every 1000 milliseconds, or once a second. The JavaScript timer for this is `$.clock.every`, started from `session.start`:

```javascript
on('session.start', async ($, e, next) => {
  $.clock.every(1000, () => $.ui.invalidate('ui.render'))
  return next(e)
})
```

If a `session.start` hook exists in the module already, put the `$.clock.every` line inside it.